**Escalation triggers in the claude-for-legal worker-classification skill**

The worker-classification skill in Anthropic's claude-for-legal repository escalates a proposed engagement if any of these applies:

- The jurisdiction uses a strict test and the work is core to the company's business (do not proceed without counsel review).
- The config notes a prior misclassification settlement or audit, which brings heightened scrutiny.
- The worker will supervise employees or have significant budget authority.
- The engagement is expected to exceed 12 months with no clear project endpoint.
- A contested prong's outcome changes the classification.

Team-specific triggers recorded in `~/.claude/plugins/config/claude-for-legal/employment-legal/CLAUDE.md` count as well.